"The handoff returns 200, yet the answers ignore the earlier analysis," writes the developer of a chess-training app. Claude Sonnet 5.5 analyses a game, then Claude Haiku 5.5 takes the follow-up questions. The developer set `prefix_mismatch_behavior` to `"error"` and expected a failure.

That setting governs history edits, not model switches. Under preserved thinking, this move is a downgrade: Claude Haiku 5.5 cannot read `thinking` blocks from Claude Sonnet 5.5, an Opus 5-series model, or a Claude Fable or Claude Mythos model. Moving from Claude Haiku 5.5 to a model that doesn't read its blocks is a downgrade too. The API drops the unreadable blocks and returns 200 in both `"error"` and `"drop_block"` modes.

With the beta header on, `input_transformations` reports each drop:

```
{"type": "thinking_dropped", "reason": "model_binding_mismatch", "path": ...}
```

The app should watch for that entry.